A cloud administrator at a manufacturer uses Claude Platform on AWS and wants to see the team's Message Batches from a shell. She holds AWS credentials, and the commands she has seen use a bearer API key.

On Claude Platform on AWS, the List Message Batches endpoint (`GET /v1/messages/batches`, beta API reference) is called on a regional host with SigV4 request signing and a workspace ID header:

```bash
curl https://aws-external-anthropic.$AWS_REGION.api.aws/v1/messages/batches \
    -H 'anthropic-version: 2026-10-21' \
    --aws-sigv4 "aws:amz:$AWS_REGION:aws-external-anthropic" \
    --user "$AWS_ACCESS_KEY_ID:$AWS_SECRET_ACCESS_KEY" \
    -H "x-amz-security-token: $AWS_SESSION_TOKEN" \
    -H "anthropic-workspace-id: $ANTHROPIC_AWS_WORKSPACE_ID"
```

The region appears twice, in the host name and in the `--aws-sigv4` value. The access key ID and secret go to `--user`, and the session token travels in `x-amz-security-token`. The `anthropic-workspace-id` header carries the workspace ID. The call lists the Workspace's batches, newest first.